Priya described the arguments of her Python forecast function for Claude as `{"latitude": float, "longitude": float, "hours": int}`. She now wants `hours` to be skippable, and her workaround has been telling Claude to send zero when it has no preference.

The cause is the schema form. In the Python Claude Agent SDK, the simple dict schema given to the `@tool` decorator, which maps names to types, requires every key. The decorator also accepts a full JSON Schema dict, and that form supports optional parameters. She lists `hours` under `properties`, leaves it out of `required`, and reads it with `args.get()` in the handler, the async function that runs when Claude calls the tool.

```python
# in the JSON Schema dict
"required": ["latitude", "longitude"],
```

```python
# in the handler
hours = args.get("hours", 12)
```

Claude can now omit `hours`, and the handler falls back to 12.